**Q: With the Python Claude tool runner in streaming mode, do I need to stitch the events together myself to get each turn's full message?**

No. The stream object accumulates the message for you, and `get_final_message()` returns it. With the beta tool runner (the SDK helper that runs your tools and manages the loop) created through `client.beta.messages.tool_runner(..., stream=True)`, iterate the runner for streams, iterate each stream for events, and then ask that stream for its message:

```python
for message_stream in runner:
    for event in message_stream:
        print("event:", event)
    print("message:", message_stream.get_final_message())

print(runner.until_done())
```

Note the indentation: `get_final_message()` is called on `message_stream` inside the outer loop, once per turn. The last line, `runner.until_done()`, is called on the runner itself after the loops finish.